`dashboard_meetings:read:admin` is the Zoom classic OAuth scope for viewing all users' meetings information on the Dashboard. In the partner-built Zoom plugin for Claude (anthropics/knowledge-work-plugins), the classic-scopes reference gives it eight APIs: List meetings, Get meeting details, List meeting participants, Get meeting participant QoS, List meeting participants QoS, List meeting participants QoS Summary, Get meeting sharing/recording details and Get post meeting feedback. QoS stands for quality of service.